At a self-storage facility, the management program opens a gate with a single mouse press. The agent's approval function asks staff only about typing, so gate openings go through unreviewed.

The fix is a larger ask-first set in `confirm`, the approval callable of the beta computer toolset in the Claude Python and TypeScript SDKs. `ASK_FIRST` is the set of tool names that `confirm` sends to a person; it approves the rest.

```python
KEYBOARD = {"type", "key", "hold_key"}
CLICKS = {
    "left_click",
    "right_click",
    "middle_click",
    "double_click",
    "triple_click",
    "left_click_drag",
    "left_mouse_down",
    "left_mouse_up",
}
ASK_FIRST = KEYBOARD | CLICKS
```

In TypeScript, where the two lists are arrays, the last line becomes:

```typescript
const ASK_FIRST = new Set([...KEYBOARD, ...CLICKS]);
```

The click list has eight members, because dragging and the separate press and release of the left button count too. Tools in neither list still run without a question.